The Messages API and the Token Counting API share the `/v1/messages` path prefix within the Claude API but do different work:

```
POST /v1/messages
POST /v1/messages/count_tokens
```

The first endpoint belongs to the Messages API and delivers messages to Claude for conversational interactions. The second belongs to the Token Counting API and counts the tokens in a message ahead of sending, which helps with managing costs and rate limits.